**Trimming noisy build output after a command runs**

Noor's mobile app build prints thousands of progress lines each time Claude Code runs it through the Bash tool. She wrapped the build in a filter script, but Claude sometimes calls the original command. She once tried rewriting the result with a hook and found that replacement worked only for MCP tools.

That limit was lifted in Claude Code 2.1.121 (April 28, 2026). PostToolUse hooks, which run after a tool call, gained the ability to replace tool output for all tools through `hookSpecificOutput.updatedToolOutput`. Before that release, replacement was MCP-only.

On 2.1.121 or later, Noor writes a PostToolUse hook that shortens the build log and supplies the result in the `updatedToolOutput` field of `hookSpecificOutput`. The trimmed text replaces the Bash tool's output, so her wrapper script is no longer needed.